**Cosine or dot product for ranking Voyage AI vectors?**

Either measure gives the same score when you compare Voyage AI embeddings, and the dot product can be computed more quickly. The two agree because these vectors are normalized to length 1. In Python, let `doc_embds` be the list of document vectors and `query_embd` the single query vector, both produced by `embed()` in the `voyageai` package. Scoring every document against the query then takes one NumPy function, `np.dot`:

```python
import numpy as np

similarities = np.dot(doc_embds, query_embd)
```